When Anthropic can't check your access during a zero data retention (ZDR) eligibility update to `POST /v1/user_profiles/{id}` (Claude API, `platform-efs-attestation-2026-11-05` beta), the response is `503` and a retry is the remedy. A credential below the developer role fails differently, as does an organization that can't mark its customers. For the latter, verify acceptance of the Platform Zero Data Retention terms and confirm that the credential comes from the organization that serves the customers. Both failures return `403`.